**What does /risk-assessment output?**

The `/risk-assessment` skill, part of the Operations plugin for Claude, is there to identify, assess and mitigate operational risks. Its output has two parts. First, every risk gets scored on two dimensions, likelihood and impact. Second, the skill lists mitigations, each with an owner. It ships with the plugin alongside other operations skills and works as a starting point for jobs like a vendor risk review in Claude Cowork. Where an admin manages plugins and Operations isn't available to you yet, you can skip it, since a vendor review prompt works without the plugin.